# Lint rules for a Claude Sonnet 5.5 request builder

Teams that assemble Claude API requests in a shared library can catch several mistakes before anything is sent. These four rules apply to agent products on Claude Sonnet 5.5.

**Rule 1: `between_tools` stands alone.** When the `thinking` type is `between_tools` (no up-front thinking), reject any other field in `thinking`, including `display`. The API answers such a request with a 400 error. Nothing is lost, because progress-update blocks in this mode come with their summaries.

**Rule 2: real-time products on adaptive thinking request summaries.** Warn unless `thinking` has `display` set to `"updates"` and the `anthropic-beta` header includes the beta `thinking-display-updates-2026-08-18`. The field is `display_` in Ruby and `Display` in C# and Go. Pair this with a client check that each `thinking` block containing text is rendered alongside the `text` blocks. Otherwise a chat interface can look silent during a long agentic turn.

**Rule 3: no user words in `tool_result`.** Fail the build of any request that puts user input there. Claude Sonnet 5.5 mistakes that placement for prompt injection (malicious instructions arriving through tool output) more often than any other.

**Rule 4: results, user, notice.** When a step includes both mid-turn user input and a harness notice such as a reminder, require this layout:

```text
user message
  tool_result block(s)
  text block with the user's words (after the last tool_result)
mid-conversation system message
  harness notice
```

The user's input travels as a user turn, and the notice follows in a separate system message. Flag any block that contains both a notice and the user's words.